**Two identical Summarizer agents now exist in our Claude workspace. All we did was run `ant apply` from a second laptop. Why the twin?**

Most likely the second laptop never received `claude-lock.json`. `ant apply`, the CLI command (version 1.30.0 or later) that creates and updates Claude API resources from files, records in that lockfile the ID of the resource each file produced. A run without the lockfile has no record of earlier work, so it creates the resources again instead of updating them. That holds on a developer machine and in CI alike.

Commit the lockfile with your resource files. Check its location too: the first run writes `claude-lock.json` into whichever directory you ran the command from, which is why you should run `ant apply` from the repository root.